Priya runs sales for a small software company and spends her mornings switching between a chat with Claude and a separate database of business contacts. She wonders whether that business data could be available in the same conversation where she drafts her outreach.

The ZoomInfo listing in the Claude marketplace addresses this. It brings ZoomInfo's verified B2B (business-to-business) company and professional intelligence into Claude conversations. The listing names four purposes: finding prospects, researching accounts, enriching buyers with verified B2B data, and acting on intent signals, meaning indications that a company may be looking to buy.

To set it up, Priya opens the ZoomInfo page in the Claude marketplace and selects "Add to Claude", which opens in a new tab.